**Q: I figured that if the server's safety check in auto mode times out, Claude Code just runs the command anyway. Doesn't it?**

It does the opposite. When the server gives no verdict for an action under auto mode's server-side classifier review, Claude Code denies the action rather than run it unreviewed.

On any connection, a missing verdict happens when the response ends before the review results arrive, or when the results arrive in a form Claude Code can't read. An LLM gateway or proxy that cuts responses short or makes the results unreadable can cause either problem. On a direct connection to the Anthropic API, there is one more trigger: the server's check fails for that action, for example by timing out.